A podcast-transcription service splits staging and production into separate workspaces of its Claude Console organization. A developer building a key inventory needs a column that shows whether each key is confined to one of them or reaches further.

That information is in the `scope` field, which the Claude Admin API includes on every API key and which says where the key can work. A key scoped to one workspace names that workspace:

```json
{"type": "workspace", "workspace_id": "wrkspc_..."}
```

A key scoped to the organization looks like this, and it can work in several workspaces:

```json
{"type": "organization"}
```

After listing keys with `client.organization.api_keys.list` in the Python SDK, the inventory reads the scope's `type`. For `workspace` it prints the `workspace_id`, and for `organization` it labels the key as usable in several workspaces.